**Q: Say I ask Anthropic's Enterprise Search plugin "What did we decide about the API redesign?" Which of my tools counts most?**

Chat. The plugin's source-management skill calls questions of the form "What did we decide..." decision queries and ranks the sources this way:

1. Chat, the conversations where decisions happen
2. Email, for decision confirmations and announcements
3. Cloud storage, for meeting notes and decision logs
4. Wiki, if decisions are documented
5. Task tracker, if decisions are captured in tasks

The skill tells Claude to use this order to weight results, not to skip sources, so the wiki and task tracker stay in scope.